A newly installed Claude Code plugin can be usable while the MCP server bundled with it still hasn't started, because the server's options haven't been set. The fix is the **Configure** choice, reached by selecting the plugin on the **Installed** tab of `/plugin`. The install summary flags this state by printing `Plugin is now active.` and then a note that starts `Its bundled MCP server needs`.